Agents, sessions and memory stores are what the SDK supports for Claude Managed Agents on Amazon Bedrock, in beta. Other Managed Agents guides may reach these under different names, but the Bedrock names take precedence there. In Python and TypeScript, agents are at `client.beta.agents` and sessions at `client.beta.sessions`. Memory stores are at `client.beta.memory_stores` in Python and `client.beta.memoryStores` in TypeScript.